With an anatomy exam a week away, Hana wants to study entirely from the explorer Claude built for her. The illustrations look professional, so she assumes the text beside them is equally vetted.

The two come from different places. In an explorer built on the `@ebi-gene-expression-group/anatomogram` package, the package supplies the accurate illustrations, while Claude writes the text in the information panels: each structure's function, clinical relevance and quick facts.

Before relying on it as a study tool, Hana should click through a few structures and compare what the panels say with her textbook or lecture notes. If something doesn't match, she flags it in the chat and asks Claude to correct it, for example by quoting her notes alongside the panel's wording.